Different pieces of work by the same creator can end up with different decisions about AI. A single illustrator's work and workflows show how: the practice is articulated first, the work is analyzed through the Creative Value and Production Lenses next, and Delegation and Diligence are applied last. This demonstration of the complete analytical flow appears in Claude Academy's "AI Fluency for creative work".